A two-person studio is tuning a Claude-powered crossword clue generator under an agreed spending limit. Their spreadsheet adds up only the eval attempts that finished, and lately many attempts have been failing partway.

Those failures still count. When cost is a guardrail in eval hill-climbing (`/claude-api hillclimb`), the repeated cycle of running an eval, changing the app and rerunning, cumulative spend is recomputed every round from two places: the `results.jsonl` files and the billed usage of failed attempts in `errors.jsonl`. The total is then checked against the ceiling agreed during planning.

If the next round would pass that ceiling, the user is asked first. The ceiling is also no reason to halt silently: when the test score, measured on held-out cases, is clearly still climbing, the loop offers to continue and the studio decides.